Pasting a link into a Slack channel doesn't guarantee that Claude can read it, and changing the web search setting won't make a blocked website reachable. Claude Tag (Claude in Slack) opens pages from an isolated workspace whose access is limited to the websites permitted by the organization's setup. A site outside that set stays blocked even when a search finds the same page. This isolated workspace is called the channel's sandbox.